`forceRemoteSettingsRefresh` is a Claude Code policy setting that arrived in version 2.1.92 (April 4, 2026). With the setting in place, the Claude Code CLI blocks startup until it has freshly fetched the remote managed settings. The behavior is fail-closed, meaning that a failed fetch makes the CLI exit and not carry on.